Devin, a freelance bookkeeper, keeps hearing that some people are more skilled at working with AI than others. General advice hasn't helped him. He wants to see what good habits look like and to find something he can try on Monday while drafting client emails. With ten minutes between appointments, he needs a page that he can scan.

The Claude Academy tutorial on the behavioral indicators of the 4 Ds of AI fluency suits him because it is built as a quick reference. It covers the AI fluency behaviors cited in the Anthropic Education Report: The AI Fluency Index. It shows what each behavior looks like, alongside specific tactics that people can try in their day-to-day work.

Devin can go to https://academy.claude.com/tutorials/the-4-ds-of-ai-fluency-behavioral-indicators, read the description of one behavior, pick a tactic, and test it on his next email.